**So I kick off these big refactors in Claude Code and then just sit there watching the screen, because I never know when it'll be done. Is there a way to get pinged?**

Yes. Claude Code has a feature called a Stop hook, and you can configure one to send you a desktop notification when a long task completes. With it set up, you start the refactor, step away from the session, and get notified once the work has finished. It also makes a good tip to pass on: Anthropic's Claude Code champion kit uses it as a sample team-channel post, with a few short sentences about the hook and the configuration shared in the thread.